Advantage Solutions, a retail solutions provider deploying Claude Enterprise, is looking beyond internal productivity in its use of Claude, according to Anthropic's case study. Chief AI Officer Bethany Miles put it this way: "We see a lot of potential here." She added that the experience had opened the eyes of the company's leadership team, which has been impressed with what Claude and Anthropic can do.